Anthropic's Verification Portal application from a vendor's link, for zero data retention or Enterprise Frontier Safeguards (beta), includes cloud and product questions. Cloud admins provide the IDs of the company's other Claude organizations, AWS accounts, Google Cloud projects, and Azure subscriptions that use Claude. For Google Cloud, the identifiers are project numbers. The product team answers whether people outside the company use a product that it built on Claude and whether they can prompt the model, and supplies a link to the product with a short description.